# Worked Example: Getting Claude to Reason Before It Records an Invoice

A developer has a tool named `record_invoice` and two goals for a Claude API integration. Claude should think about the line items before calling the tool, and the tool input should always have the expected shape. The `tool_choice` setting, which controls whether Claude must call a tool, takes `auto`, `none`, `any`, or `tool`. The last two force a call.

**Attempt 1: force the call with extended thinking.** With `tool_choice` set to `tool`, the request fails with a 400 error. Extended thinking, which is deprecated, accepts only `auto` and `none`, and `any` fails the same way.

**Attempt 2: force the call with adaptive thinking.** On a model that supports forced tool use, the request succeeds. The response opens directly with the `record_invoice` call and contains no thinking block, so the first goal is unmet. On a model that doesn't support forced tool use, the result would be worse, because such models reject forcing on every request.

**Attempt 3: use `auto` and instruct Claude.** This value works under both adaptive and extended thinking. The developer moves the requirement into the prompt:

```text
Check that the line items add up to the total.
Then call record_invoice with the invoice details.
```

Claude now has room to think ahead of the call. Under adaptive thinking, it does so when the request calls for it.

**The second goal.** Forcing isn't the feature to reach for when shape matters. Strict tool use and structured outputs exist to guarantee the shape of the tool input or of the answer. Because the invoice data travels as tool input, the developer adds strict tool use to `record_invoice` and leaves `tool_choice` at `auto`.